A freelance consultant named Tomasz advises two small brands. One pays for the top subscription he has seen among his clients, and the other is on a cheaper tier. Before he suggests that either of them connect their seller data to Claude, he wants to know whether both accounts qualify.

The answer depends on the plan. The Helium 10 plugin for Claude, listed in the Claude marketplace, states: "Requires an active Helium 10 Diamond plan. Lower-tier accounts are not supported." Tomasz therefore checks two things for each client: that the Helium 10 plan is Diamond, and that it is active. A client with an active Diamond plan meets the requirement and can use the "Add to Claude" link on the listing. The client on a tier below Diamond cannot use the plugin with that account.